**How to retrieve every invite with the Claude API's List Invites endpoint**

List Invites (`GET /v1/organizations/invites`) returns an organization's invites one page at a time. It uses cursor pagination: instead of a page number, you pass the ID of an object, and the API returns the results next to that object.

1. Choose a page size. The `limit` parameter sets the number of items per page. It accepts `1` through `1000` and falls back to `20` when left out, so a larger value means fewer requests.

```bash
curl "https://api.anthropic.com/v1/organizations/invites?limit=1000" \
    -H 'anthropic-version: 2026-10-21' \
    -H "Authorization: Bearer $ANTHROPIC_API_KEY"
```

2. Collect the invites from `data`, the array of `OrganizationInvite` objects in the response.

3. Check the boolean `has_more`. It tells you whether more results exist in the direction you are paging. Stop when it is `false`.

4. When it is `true`, take `last_id`, the final ID in `data`, and send it as `after_id`. The API then returns the page immediately after that object. Here `$LAST_ID` holds the value from the previous response:

```bash
curl "https://api.anthropic.com/v1/organizations/invites?limit=1000&after_id=$LAST_ID" \
    -H 'anthropic-version: 2026-10-21' \
    -H "Authorization: Bearer $ANTHROPIC_API_KEY"
```

5. Repeat steps 2 to 4.

Moving backward uses the mirror pair. The response's `first_id` is the first ID in `data`, and passing it as `before_id` returns the page immediately before that object. Both `first_id` and `last_id` are typed as string or null, so code should handle a null value before using either one as a cursor.